**I'm new to Claude Managed Agents. Do I have to define a bash tool and a web search tool myself, or do they come with the platform?**

They come with the platform, as part of the built-in agent toolset. To give an agent that toolset, put an entry whose `type` is `agent_toolset_20260401` in the `tools` array of your raw HTTP request to `POST /v1/agents`, sent with the beta header `anthropic-beta: managed-agents-2026-04-01`. The tools you can configure inside that entry include `bash`, `web_fetch` and `web_search`, each addressed by name:

```json
"tools": [
  {
    "type": "agent_toolset_20260401",
    "configs": [
      { "name": "web_fetch", "enabled": false },
      { "name": "web_search", "enabled": false }
    ]
  }
]
```

This entry supplies the toolset and switches off its two web tools.